A team translating subtitles for a streaming site runs the `ant` CLI in a scheduled job that targets Claude on Amazon Bedrock with `ANTHROPIC_BEDROCK_REGION=us-west-2`. A new developer is looking for the place to paste keys into the command, and wonders which identity the job uses.

No keys go on the command line. When the latest version of `ant` targets Bedrock's `bedrock-runtime` endpoint, it signs requests with credentials from the default AWS credential chain, so it uses what the machine already has configured for AWS.

There is one exception: signing with the default chain applies unless the environment variable `AWS_BEARER_TOKEN_BEDROCK` is set. To have the subtitle job sign with its chain credentials, the developer checks the job's environment and leaves `AWS_BEARER_TOKEN_BEDROCK` unset.